**A tokenless request arriving at a Claude Desktop bootstrap server**

Server logs may show a configuration request from Claude Desktop that has no bearer token at all. The right reply is `401`. The app makes that request first whenever the admin has configured no request headers and the user has to sign in. Otherwise it presents either the bearer token of the signed-in user or the admin-configured headers. The endpoint receiving these calls is the bootstrap server, the self-hosted HTTPS service that returns each user's Claude Desktop configuration.